**`fallback` blocks: no need to edit them out of saved responses**

`fallback` blocks appear in a Claude response at each handover to another model. With the client-side refusal fallback middleware (beta) registered, they can stay in your stored history, because the middleware removes them before a request is sent. Thinking blocks in the other turns, those with no `fallback` block, go out unchanged, and the API drops whichever ones the fallback model can't read. One caution: other blocks inside a turn that does have a `fallback` block may still need manual removal, depending on the SDK.